**One habit that serves both caching and reasoning**

A team that has stopped altering earlier content in order to keep its prompt cache hits has already done what Sonnet 5.5, Claude Mythos 5.1 or Claude Fable 5.2 needs for replayed `thinking` blocks to stay valid, at no added cost. The overlap also runs the other way: removing an edit that was invalidating reasoning usually raises the cache-hit figures, since most edits of that kind restart the cache as well. The shared habit is an append-only harness, and the Claude API behavior it satisfies alongside prompt caching is preserved thinking.